Listing a PDF's annotations and forms in JavaScript means finding out, page by page, what type each annotation has, what it contains and where it is placed. With pdfjs-dist, those three answers are held in `subtype`, `contents` and `rect` respectively. The annotation objects come from `await page.getAnnotations()`, which the REFERENCE.md of the pdf skill in anthropics/skills calls on each page of a file named `annotated.pdf`.

```javascript
const pdf = await pdfjsLib.getDocument('annotated.pdf').promise;
const page = await pdf.getPage(1);
const annotations = await page.getAnnotations();
annotations.forEach(annotation => {
    console.log(annotation.subtype, annotation.contents, JSON.stringify(annotation.rect));
});
```